The Claude 4 Invite Contest gave each participant a unique referral link for inviting new users to Claude. The link appeared in an in-app banner in the bottom left corner, on desktop or mobile. Participants could send it to friends and family, and posting it on social media was also allowed. A new user who signed up through the link and sent at least one message to Claude earned the participant an entry in the drawing for four months of the Max plan.